An engineering manager reading about agents that write whole applications asks a pointed question: once the code is written, does the agent itself push it to the cloud? In the Canopy build plan, `prompts/canopy/BUILD_PLAN.md` in Anthropic's archived riv2025-long-horizon-coding-agent-demo repository, it does not. The plan states: "Deployment is handled separately via CI/CD - agent only builds the app". The coding agent's work on the Canopy project management app covers building it, including the static output that `npm run build` places in `dist/`. Deployment belongs to the automated CI/CD pipeline, where, according to the plan, GitHub Actions runs `cdk deploy` and an S3 sync. The repository is provided as-is, and its README advises reviewing its IAM policies before deploying to an account with real workloads.